**Why Claude Desktop on Windows ignores a user policy**

If settings under `HKCU\SOFTWARE\Policies\Claude` have no effect in Claude Desktop on Windows, look at the machine hive. The app doesn't combine the two hives, and very little is needed to switch user policy off: one value of type `REG_SZ`, `REG_EXPAND_SZ`, or `REG_DWORD`, even an empty string or a set unnamed default value. Any such value directly under `HKLM\SOFTWARE\Policies\Claude` means machine policy is present.